**Thinking in long conversations: Claude Opus 5.5 and the Messages API**

Claude Opus 5.5 (`claude-opus-5-5`) launched on September 22, 2026 for long-running agentic coding and knowledge work, with a 1M token context window and 128k max output tokens. Its adaptive thinking is always on, so a request influences how deeply the model thinks but not whether it thinks.

The `thinking` field is the wrong control for this model. At launch, both `thinking: {"type": "disabled"}` and `thinking: {"type": "enabled", ...}` returned a 400 error. A correct request omits the field and sets depth through the effort parameter. Forced tool use was rejected too: `tool_choice` types `any` and `tool` returned a 400 error, as on Claude Fable 5.1, and the replacement is `auto` with strict tool use.

Thinking blocks also depend on what came before them. The API's prefix check can fail a thinking block when `system`, `tools`, or earlier messages have been edited. On September 14, 2026, the `thinking-binding-controls-2026-08-01` beta header gained a way to observe this. When a block fails the check and the API doesn't enforce the check on that request, the block reaches the model unchanged, and `input_transformations` carries a `thinking_mismatch_allowed` entry naming it. A log of those entries shows where an application edits its history, which is worth knowing before `prefix_mismatch_behavior` enforces the check.

A second beta from the same date bears on shortening history. On-demand compaction, on the Claude API with the `compact-2026-09-04` header, replaced older messages with a signed summary block and allowed recent turns to follow it word for word. On models with preserved thinking, the thinking in those kept turns can stay valid.